**Org-wide patterns in the Auto-join channels table**

**Org-wide** marks the organization's channel-name patterns when they appear in the **Auto-join channels** table on a workspace's page in Claude Tag. An Owner can attach a bundle to an **Org-wide** pattern from that workspace's table. Doing so creates a channel rule that covers only the matching Slack channels in that workspace. The pattern itself isn't edited there; changes to it are made on the **Slack** page, which covers every connected workspace.